Cowork is used at Thomson Reuters for product analytics on NPS data, CTO Joel Hron told Anthropic. A team supplies an Excel file of survey scores and written feedback along with a prompt such as "Compare performance across quarters, identify major themes in the comments, highlight what is changing, and draft a summary for a leadership readout." Cowork returns a structured analysis and draft narrative that can be shaped into a memo or presentation. Hron cautioned that it is not publish-without-review: teams validate the numbers and refine the narrative.